A payments operations specialist suspects that tonight's failed charges come from outside her company and needs to know what to do if she is right. The correlation table in the fictional card-declines triage reference in Anthropic's `anthropics/oncall-kit` repository covers two external causes. When one processor's declines have spiked and its status feed shows degradation, that usually means an upstream outage; the step is to propose failover per the runbook and route to `@payments-core`, the example's team (seen 5×). When declines are up for only one card network and issuer-decline codes dominate, that usually means an issuer-side event, "not ours"; the step is to send comms to support and take no code action (seen 3×). The table says "usually," and its counts and team names are sample data from a made-up web shop.